Five kinds of items appear as manageable from Claude in one Claude marketplace listing: folders, users, groups, roles and access requests. The same listing says that users can also run SQL reports. Both capabilities apply to work with the Delinea Platform and Secret Server, and the listing that claims them belongs to the plugin called Delinea Secret Server.